# The life cycle of a Claude Tag channel under Terraform

Claude Tag holds the settings that shape Claude's behavior in Slack. Anthropic's Terraform provider manages those settings through the Claude Tag API, which is in beta and available only to Claude Enterprise organizations. One `anthropic_beta_claude_tag_slack_channel` resource declares the settings of one Slack channel, and the channel can be in three situations with respect to it.

## While Terraform manages the channel

The configuration files win over hand edits. When someone changes a setting outside Terraform, the next `terraform apply` undoes most such changes. Teams that would rather block the edits than revert them afterwards can use Claude Tag read-only mode, which stops most manual edits before they happen.

## When Terraform lets go

Management can end while the channel stays in Claude Tag. A `removed` block takes the place of the resource block, its `lifecycle` sets `destroy = false`, and `terraform apply` completes the change:

```hcl
removed {
  from = anthropic_beta_claude_tag_slack_channel.incidents

  lifecycle {
    destroy = false
  }
}
```

## When Terraform destroys the resource

Destruction takes the channel out of Claude Tag, and nothing brings its data back. The settings, sessions, memory and other Claude Tag data of the channel are deleted. This holds even for a channel that Terraform didn't set up, such as one that was imported later.

The resource carries deletion protection, so a removal needs two applies. The first one turns protection off and, in most cases, turns Claude off in the channel as well. The second one follows after the resource block is deleted from the configuration, and it performs the removal.